"List Compliance Roles" and "Get Compliance Role" are two GET endpoints of the Claude Compliance API. The first, at `/v1/compliance/organizations/{org_uuid}/roles`, lists an organization's Compliance Roles. The second, at `/v1/compliance/organizations/{org_uuid}/roles/{role_id}`, retrieves a single Compliance Role. Both identify the organization with `{org_uuid}`, and the second also identifies the role with `{role_id}`.

```
GET /v1/compliance/organizations/{org_uuid}/roles
GET /v1/compliance/organizations/{org_uuid}/roles/{role_id}
```